Priya runs the platform team at a logistics company, and each product squad has its own workspace on the Claude API. She has been keeping a spreadsheet of how much traffic each squad is allowed to send, but it drifts out of date whenever someone changes a setting, and she wants the numbers to come from the API itself.

The List Workspace Rate Limits endpoint of the Claude API lists one workspace's rate limits. It is a `GET` request, and the workspace is named in the path:

```
GET /v1/organizations/workspaces/{workspace_id}/rate_limits
```

The `workspace_id` path parameter is a string holding the ID of the workspace. Priya's script calls the endpoint once for each squad's workspace ID. By default the response covers only limits with a workspace-level override, so she adds `include_inherited=true` to see the values inherited from the organization too.